**Three things removed by `client.beta.sessions.delete(session.id)`**

`client.beta.sessions.delete(session.id)` is the Python SDK call that deletes a Claude Managed Agents (beta) session. It removes the session's record, its events and its associated sandbox, and the deletion is permanent.

```python
client.beta.sessions.delete(session.id)
```

A session in the `running` status cannot be deleted. It first has to receive a `user.interrupt` event sent by itself and become `idle`. Files that the session produced are erased as well, so download them ahead of time.